A recruiter builds candidate profiles with a small script and types a dot character in front of each skill. She wants real lists in Word and wonders whether her typed dots count.

They do not, according to `docx-js.md`, the docx skill tutorial in the resume-generator demo of the anthropics/claude-agent-sdk-demos repository on GitHub. The tutorial tells Claude always to build lists with the `numbering` config of the `docx` JavaScript library and never to use unicode bullets, because those create fake lists that don't work properly. It marks both of these as wrong:

```javascript
new TextRun("• Item")           // WRONG
new SymbolRun({ char: "2022" }) // WRONG
```

The fix is to define a list in the Document's `numbering` config with `LevelFormat.BULLET` and attach each paragraph to it, for example with `numbering: { reference: "bullet-list", level: 0 }`. That produces a real Word list.